**Retrieved few-shot examples in classification**

Retrieved few-shot examples are labeled samples, found by semantic search over training data, that are placed in the prompt alongside the item to classify. In the Claude Cookbook guide "Classification with Claude", which runs on Claude Haiku 5.5, they help the model separate similar categories by showing how tickets with similar language were labeled. The guide's illustration is an insurance ticket that mentions "unexpected charges". Seeing past tickets labeled "Billing Disputes" next to ones labeled "Billing Inquiries" helps Claude understand the subtle difference between the two.